**Monitoring and logging computer use agents**

"Monitor and log agent actions" is a recommendation in Anthropic's May 2026 article "Best practices for computer and browser use with Claude." Developers should log the full sequence of actions the agent takes, including screenshots at each step. Anthropic gives three reasons: the log lets a team detect anomalous behavior, audit what happened when something goes wrong, and build a feedback loop that improves the system's robustness over time. The advice holds whether or not prompt injection classifiers are in use.